**The metric line in a report spec**

A metric line is how the report-builder skill in Anthropic's Small Business plugin defines one number in a report spec, its saved report definition. Each metric takes one line with a name, a formula and a bracketed data source:

```
<name>  =  <formula>  [source]
Labor percent  =  payroll expense / net revenue          [QuickBooks]
```

The bracketed part is required. Every metric must name its source, because a metric without one is a metric nobody can reproduce next month.